A game studio runs two agents on the same repository with the Claude Agent SDK. One uses the `claude_code` preset, the prompt from the Claude Code CLI, and the other has a hand-written prompt. Nadia keeps pasting the project's conventions into both configurations, and the copies drift apart.

A CLAUDE.md file solves this. It gives Claude persistent project context and instructions. The SDK injects the file's content into the conversation and leaves the system prompt untouched, which is why it works with any system prompt configuration: preset, preset with `append`, custom string or the minimal default.

Nadia puts the conventions in `CLAUDE.md` or `.claude/CLAUDE.md` in the working directory. The file loads when the `'project'` setting source is enabled, as it is with default `query()` options. If she sets `settingSources` (TypeScript) or `setting_sources` (Python) herself, she includes `'project'`.